**I check `isSent` after every `$.ui.notify` call in my Claude Code mod, so I don't need any error handling, do I?**

You still do. `$.ui.notify`, the mods API call that sends a terminal notification, resolves to `{ isSent: false, reason }` for outcomes such as disabled notifications, but it rejects instead of resolving in three cases:

* `text` isn't a string.
* Another mod's hook on `ui.notify` returns `{ deny }`.
* Writing to the terminal fails.

In those cases there is no result to check, so add a rejection handler:

```javascript
const fallBack = () => $.ui.toast('Build finished')
$.ui.notify('Build finished').then(sent => {
  if (!sent.isSent) fallBack()
}, fallBack)
```

The second argument to `then` shows the toast when the call rejects.